Sofia, an FP&A analyst, shows her director a chart that Claude Cowork built comparing company revenue growth with GDP growth and inflation. The director likes it but asks about jobs and consumer mood. Sofia's first thought is that she has to start the analysis over.

A follow-up prompt in the same Claude Cowork conversation handles it. Claude can pull additional indicators from FRED, the economic data site it reaches through Claude in Chrome, and update the existing chart with all of them in one pass. Sofia writes:

```
Add unemployment rate and consumer confidence to the comparison. Update the chart to show all four indicators against our revenue growth.
```

Claude fetches the two new indicators and updates the chart. She checks that the FRED values line up with the quarters she asked for before passing it on.